Professional services delivery teams have an Anthropic webinar made specifically for them, led by Boris Cherny, who heads Claude Code at the company. Its program includes dedicated question-and-answer time with Cherny, offered as a chance to hear the latest from him. Anthropic lists the session as on demand, under the title "Claude Code for Service Delivery: Learn from Boris Cherny, Head of Claude Code".